A product manager has just moved from a consumer app company to a commercial bank. Used to shipping fast and fixing things afterward, she is about to promise executives an AI agent within weeks.

Anthropic's financial services guide to building autonomous AI agents explains why that promise is risky. It says that, unlike other industries where teams can deploy and iterate quickly, financial institutions must navigate regulatory approvals, risk assessments and stakeholder alignment at each stage. The guide calls realistic implementation timelines critical for success.

It lists three benefits of setting appropriate expectations upfront: doing so helps secure executive buy-in, allocate sufficient resources, and avoid the perception of failure when deployments take longer than anticipated. Her schedule should leave room for approvals, risk assessments and alignment at every stage, and executives should see it at the start.